An interrupted call on a Claude Enterprise MCP tunnel is one that fails because the tunnel client's connections closed while it was in progress. Such closures are routine and can come at any time of day. The member or Claude has to send the failed call again. Longer calls carry more risk, so long-running tools on the MCP server should be safe to call more than once.